**Q: Can someone show the Python for retrying a blocked Fable 5 call on Opus 4.8 with the credit token, by hand?**

Read the token from `stop_details` and attach it only when it is not `None`, since it exists only when the blocked Claude Fable 5 request had a billable cached prefix. In the Anthropic Python SDK, the token goes in `extra_body` and the beta name in `betas`. Pass the same `system`, `messages` and `tools` as the blocked request. Use this only when you are not using server-side fallback.

```python
from anthropic import Anthropic

client = Anthropic()

def retry_on_opus(blocked_response, messages, system=None, tools=None):
    credit = getattr(blocked_response.stop_details, "fallback_credit_token", None)
    kwargs = {"model": "claude-opus-4-8", "max_tokens": 1024, "messages": messages}
    if system is not None:
        kwargs["system"] = system
    if tools is not None:
        kwargs["tools"] = tools
    if credit is not None:
        kwargs["betas"] = ["fallback-credit-2026-06-01"]
        kwargs["extra_body"] = {"fallback_credit_token": credit}
    return client.beta.messages.create(**kwargs)
```